**Q: This is my first year directing a clinic. Does the legal-clinic plugin recommend a supervision style, and is there anything to decide after I pick?**

The cold-start interview skill in Anthropic's legal-clinic plugin says, "There's no right answer." According to the skill, the choice depends on your students' experience level, your caseload and how you already run supervision.

There is a follow-up for two of the three styles. If you choose the formal review queue or configurable flags, the skill also captures what should trigger a flag. Its prompts are whether court filings always should, whether any deadline mention should, and whether topics like domestic violence, immigration status or criminal exposure should. The third style, lighter-touch, adds no extra flags.